The Desktop Steward plugin in the Claude marketplace includes a connector that is also named Desktop Steward. Under "What's included," the plugin's listing says that this connector connects to relay.desktopsteward.com. It is one of two items shown there, alongside a component named desktop-steward. The plugin as a whole lets Claude work with files through the Desktop Steward app on the user's computer.